**Catching a leftover API key before an `ant` call to Bedrock**

Imagine that your shell startup file still exports `ANTHROPIC_API_KEY` from earlier work. An `ant` CLI request with a Bedrock region can then leave for a different destination, since the key outranks the region. The same holds for `ANTHROPIC_AUTH_TOKEN`, an `ant` profile, Workload Identity Federation variables and configuration for another cloud platform. You can test for this without sending a message to Claude: look for a `Bedrock` row marked `(active)` in the output of `ant auth status`, run with the identical `ANTHROPIC_BEDROCK_REGION` or `--bedrock-region` value.